**How to prepare a briefing on Claude Fable 5.1 before planning a migration**

Suppose an engineering lead asks for a short briefing on Claude Fable 5.1, the legacy model that the team's application calls through the Claude API as `claude-fable-5-1`. The current Fable model is Claude Fable 5.2, and the lead wants to know whether to move. These steps gather the material.

1. Establish the timeline. The "Model deprecations" page (https://platform.claude.com/docs/en/about-claude/model-deprecations) gives lifecycle status and retirement commitments across all Claude models, so it covers both the model in use and any candidate replacement. Record that Claude Fable 5.1 is Active (legacy) and will retire no sooner than September 1, 2027.

2. Compare costs. The full price list is on the Pricing page (https://platform.claude.com/docs/en/about-claude/pricing), which also includes prompt caching rates and batch discounts. Base prices per million tokens are $10 input and $50 output for Claude Fable 5.1, against $8 and $40 for Claude Fable 5.2. A workload that uses the Batch API or prompt caching should be priced with those rates too.

3. Attach the safety background. The system card for Claude Fable 5.1 describes its safety evaluations and deployment decisions. Link to https://www.anthropic.com/claude-fable-5-1-mythos-5-1-system-card, and tell readers that the document is shared with Claude Mythos 5.1. That model has the same capabilities and is limited to organizations verified through Anthropic's verification programs, and the card addresses both.

With these three links, the briefing covers dates, prices and safety record, each taken from the page responsible for it.